Expect up to three prompts between starting and finishing a submission of a Sign in with Claude OAuth app (beta). You might be handed a TXT record under **Prove your domain**: create it where you manage DNS, click **Check**, wait for **Proven**, and click **Continue**. You might be offered **Include your connectors**, for connectors that go along with the app's review. You might see a terms checkbox, which you select. The Claude Console button that opens this dialog box and the one that completes it have the same label, **Submit for review**.